"No external indexing" describes how Claude enterprise search, on Team and Enterprise plans, handles data from connected services such as Slack or Microsoft 365. Search results are generated by making MCP calls, MCP being the standard through which the project's connectors reach those services. No data from the connected services is indexed in Anthropic's systems for serving queries.